Ingrid needs her Rust MCP (Model Context Protocol) server to call several National Weather Service URLs that each return a different JSON shape. She has been copying the HTTP code into every tool, and users sometimes type the state as "ny".

The weather tutorial for the `rmcp` crate uses one generic helper:

```rust
async fn make_nws_request<T: DeserializeOwned>(url: &str) -> Result<T> {
    let client = reqwest::Client::new();
    let rsp = client
        .get(url)
        .header(reqwest::header::USER_AGENT, USER_AGENT)
        .header(reqwest::header::ACCEPT, "application/geo+json")
        .send()
        .await?
        .error_for_status()?;
    Ok(rsp.json::<T>().await?)
}
```

It sends a `reqwest` GET with a User-Agent header and `Accept: application/geo+json`, calls `error_for_status()`, and deserializes the body into whichever `T` the caller names. The `get_alerts` tool uppercases the code before building the URL:

```rust
let state = state.to_uppercase();
let url = format!("{NWS_API_BASE}/alerts/active/area/{state}");
```

`NWS_API_BASE` is `https://api.weather.gov`, and `USER_AGENT` is `weather-app/1.0`.